**Our inventory agent checks dozens of warehouses, one tool call each, and the waiting adds up. Does Claude Platform offer something better than plain tool use here?**

Use programmatic tool calling. With traditional tool use, each call needs a round trip through the model, so dozens of lookups mean dozens of times the model is sampled. Programmatic tool calling changes who issues the calls: Claude writes one script, runs it in a code execution container, and the script invokes your tools. Because the model is not sampled between those calls, latency drops for workflows with many tool calls.

To turn it on, include the code execution tool at version `code_execution_20260120` or later, add `"allowed_callers": ["code_execution_20260120"]` to the warehouse tool, and choose a model that supports the feature, such as claude-opus-5-6.